The operations director at a clinic network tells Hannah that the Slack bot's reports read like academic papers. She asks for short findings with the main number first. Hannah searches the bot's Slack handlers for something to reword and finds nothing about tone.

In the Claude Cookbook's Slack data analyst bot, the analysis style comes from the Claude Managed Agents agent that the bot wraps, and that agent is defined in the Python notebook `data_analyst_agent.ipynb`. Hannah swaps the agent's system prompt in that notebook and re-runs it. Re-running creates a new agent and saves its ID to `.env` for the bot to pick up. The bot's setup code reads those values:

```python
load_dotenv(override=True)
ANALYST_AGENT = {
    "id": os.environ["ANALYST_AGENT_ID"],
    "version": int(os.environ["ANALYST_AGENT_VERSION"]),
}
```

The bot passes this ID and version when it creates a session for a Slack thread.